# Two allowFrom lists compared: DMs and groups in the Telegram plugin

The name `allowFrom` appears at two levels of `~/.claude/channels/telegram/access.json`, the file where the Telegram plugin for Claude Code (`telegram@claude-plugins-official`) stores its access and delivery configuration. The two arrays control different things and pair with different settings.

| | Top-level `allowFrom` | Per-group `allowFrom` |
| --- | --- | --- |
| Location | Root of the file | Inside an entry of `groups` |
| Purpose | Lists users allowed to DM the bot | Restricts which senders can trigger the bot in that group |
| Companion key | `dmPolicy` | `requireMention` |

**Direct messages.** The root array holds numeric Telegram user IDs written as strings, such as `["412587349"]`. Its companion, `dmPolicy`, sets the handling of DMs from senders who are not in the array. With `"pairing"`, such a sender receives a pairing code and the message is dropped.

**Groups.** The array inside a group entry narrows the set of members who can set the bot off. Its companion, `requireMention`, limits responses to @mentions and replies when it is `true`. Changing it to `false` is not enough alone, because the bot's privacy mode, a filter Telegram applies to group messages on its servers, also has to be disabled via BotFather.

**Empty lists behave differently.** An empty per-group array is permissive: any member can trigger the bot, subject to `requireMention`. An empty root array approves nobody, so every DM falls to `dmPolicy`. A missing `access.json` shows this case, since the plugin treats an absent file as the `pairing` policy with empty lists, and the very first DM starts pairing.

```json
{
  "dmPolicy": "pairing",
  "allowFrom": ["412587349"],
  "groups": {
    "-1001654782309": {
      "requireMention": true,
      "allowFrom": []
    }
  }
}
```